Logging the verdict your AI security server would have given, while actually returning `allow` for every file frame, lets you rehearse file rules (beta) in Claude Enterprise's Inference hooks and keep blocking denied prompts and tool calls. Be aware that any file frames that fail during this rehearsal count toward the circuit breaker, whose trip halts prompt checks as well. The technique is needed because **Shadow mode**, where a deny blocks nothing, has no files-only form and suspends blocking for prompts and tool calls along with files.